Async tools, the Claude Managed Agents feature that lets an agent keep working while tool calls run, should be left off in three platform or model situations. The first is Amazon Bedrock. The second is a self-hosted Claude Managed Agents server, which is a different thing from a self-hosted sandbox. The third is a model that doesn't support async tools.